Five dollars per run is the spending cap that the daily-brief quickstart in anthropics/claude-quickstarts sets for its agent on Claude Managed Agents. In the deployment file that figure is written as `"500"`, in quotation marks, because the amount is a string expressed in cents. It sits beside `currency: USD` inside `max_list_cost`, which belongs to a `budget` of `type: limit` in the frontmatter of `deployment.md`:

```yaml
budget:
  type: limit
  max_list_cost:
    amount: "500"
    currency: USD
```